**Q: Does the catalyst-calendar skill require Google Calendar?**

It doesn't; integration with Google Calendar is listed as optional. The catalyst-calendar skill in the anthropics/financial-services repository names two other outputs in its final step. One is an Excel workbook containing the calendar view, with sortable columns. The other is the weekly preview, delivered as an email or note written in markdown. A team that skips the Google Calendar option still has the workbook of upcoming catalysts and the markdown preview from the skill's output step. The Google Calendar integration is an addition to those two deliverables.